After a `fallback` block, which shows that another model took over a refused turn under the Claude API's Resumable Messages beta, the display and the `messages` array need different treatment. When the fallback model starts text from the refused output again, remove the earlier copy from what the user sees. Leave that copy in `messages`. For example, a chat interface would hide the refused model's restarted paragraph on screen while still sending its complete block on the next request.